Checkout screens at a garden-center chain run a Java application, and marketing wants Claude to write one-line care tips to print on plant receipts. The developer needs the dependency coordinates and the shape of a first call.

The Anthropic Java SDK for the Claude API is on Maven Central. It is added with this line:

```kotlin
implementation("com.anthropic:anthropic-java:3.27.0")
```

The client comes from `AnthropicOkHttpClient.fromEnv()` in the package `com.anthropic.client.okhttp`, and the request is assembled with a builder:

```java
import com.anthropic.client.okhttp.AnthropicOkHttpClient;
import com.anthropic.models.messages.MessageCreateParams;
import com.anthropic.models.messages.Model;

static void main() {
    var client = AnthropicOkHttpClient.fromEnv();
    var message = client.messages().create(MessageCreateParams.builder()
        .model(Model.CLAUDE_OPUS_5_6)
        .maxTokens(1024)
        .addUserMessage("Write a one-line care tip for lavender.")
        .build());
    IO.println(message.content());
}
```

`Model.CLAUDE_OPUS_5_6` selects Claude Opus 5.6, and `addUserMessage` supplies the prompt. Both `messages()` and `content()` are method calls, and `message.content()` holds the reply.